**VS Code notes and notices added in Claude Code 2.1.333**

Claude Code 2.1.333 (November 30, 2026) added three messages in VS Code. A note in the conversation appeared when a fallback model answered. A note in the diff tab and the permission prompt appeared when Claude wrote over a file that the editor can't show. A notice appeared when an MCP server asked for input that the panel cannot show, a request that had previously been declined silently.